**Q: We already run Postgres and would rather not add another datastore. Can the Claude Agent SDK for Python keep session transcripts there, and what driver does it need?**

It can, through the reference adapter `PostgresSessionStore` in `postgres_session_store.py`. The class implements `SessionStore`, the SDK's protocol for transcript backends, on top of `asyncpg`, the native asyncio driver for Postgres. Install the driver next to the SDK:

```bash
pip install claude-agent-sdk asyncpg
```

The adapter isn't part of the installed package. You copy it from the repository's `examples/` directory, and it isn't maintained as production code. Before production use, size the `asyncpg` pool to at least your expected number of concurrent sessions, and don't share it with request-handler code that holds connections.